**Q: I already containerize my local MCP servers with minimal mounts. What's the next tier of hardening?**

Harden the container itself. A seccomp profile restricts which system calls the Model Context Protocol (MCP) server can make, and a Linux security module such as AppArmor or SELinux restricts what it can reach. Often this takes no more than enabling your distribution's defaults. Past that point, run the servers under a microVM or in a separate user account. Whichever level you choose, pair the isolation with network controls, such as denying network access or filtering outbound traffic, so the sandbox can't exfiltrate the small amount of data that remains visible to it.